`Restored the code, but skipped N files` is a warning that Claude Code shows after you pick **Restore code** or **Restore code and conversation** in the `/rewind` menu. One cause is links: any tracked path that is a symlink or a hard link is skipped and keeps its current contents. To undo the session's changes to such a file, ask Claude to reverse the edit or edit it yourself. Files can also be skipped for other reasons.